# Claude Opus 5.6: purpose, limits and thinking

Claude Opus 5.6 (model ID `claude-opus-5-6`) is Anthropic's model for long-running agentic coding and knowledge work, and it is the recommended starting point for most workloads. Developers typically use it for autonomous coding agents that run for several hours, refactoring at large scale, complex systems engineering, workflows that depend heavily on vision, and computer use.

## Input and output

The model accepts text and images and returns text. Its context window is 1M tokens, and its maximum output on the synchronous Messages API is 128K tokens.

How much text fits in a million tokens depends on the tokenizer, the component that splits text into tokens. The current tokenizer arrived with Claude Opus 4.7, and on it 1M tokens comes to roughly 555k words, or 2.5M Unicode characters. Models released before that tokenizer fit about 750k words in the same number of tokens, so the older ratio overstates what Claude Opus 5.6 can hold.

## Thinking

Claude Opus 5.6 uses adaptive thinking, in which the model itself decides how much to think. This mode is always on. The developer's control over its depth is the effort parameter, whose default on the Claude API is `medium`. Adaptive thinking differs from extended thinking, the manual `budget_tokens` mode found on earlier models.

## Speed and knowledge

Relative to the current Claude lineup, the latency of Claude Opus 5.6 is rated Moderate. Two dates describe its knowledge, the reliable knowledge cutoff and the training data cutoff, and for this model both are October 2026.